If a C# conversation with Claude stops advancing after a mid-loop change, check what was pushed into the history. The Claude API's beta tool runner in the C# SDK normally runs each requested tool and appends the turn. It does neither for a turn in which the state was marked as modified, and progress then depends on the developer supplying both the assistant message and a tool result. The two methods that set this mark are `PushMessages()` and `SetParams()`.